**Q: Checklist please: what do I add to a one-way Claude Code channel so Claude can respond through it?**

You add a reply tool, a standard MCP tool that Claude calls to send messages back over the channel. It has three components:

1. **Capability:** a `tools: {}` entry in the capabilities passed to the `Server` constructor, so Claude Code discovers the tool.
2. **Handlers:** tool handlers that define the tool's schema and implement the logic that sends the message.
3. **Instructions:** an `instructions` string in the `Server` constructor that tells Claude when and how to call the tool.

The `Server` class comes from the `@modelcontextprotocol/sdk` package. With these in place, an alert forwarder becomes a two-way channel like a chat bridge. Channels, the MCP servers that push events into Claude Code sessions, are in research preview.